Claude 3.5 Sonnet proved essential to AppFolio for more complex property management needs because of its ability to process nuanced context, according to Anthropic's case study of the real estate software company. AppFolio reported the result this way: "We're seeing a much higher acceptance rate with Sonnet because the model can be more informed and make more intelligent responses."